**Q: My skill folder has several extra files besides SKILL.md. When does Claude actually look at those?**

Only as needed. Anthropic's "Complete Guide to Building Skills for Claude" calls these "linked files" and makes them the third level of progressive disclosure, the three-level system by which a skill's content is loaded. Linked files are additional files bundled within the skill directory, and Claude can choose to navigate and discover them when a task calls for it. The two levels above work differently: the YAML frontmatter is always loaded in Claude's system prompt, and the `SKILL.md` body is loaded when Claude thinks the skill is relevant to the current task.